**Decision Guide: Which Part of MCP's Fifth Spec Release Applies to Your Server?**

The fifth spec release of the Model Context Protocol (MCP), as described in Anthropic's Claude changelog on July 28, 2026, changed three areas of the protocol. A developer who builds an MCP server can match a goal to the relevant change.

**If the goal is to host the server on serverless or edge infrastructure,** look at the stateless core. MCP now follows a request/response model in place of the bidirectional stateful protocol it used before, and the changelog gives that shift as the reason servers can deploy in those environments.

**If the goal is an interactive UI or long-running work,** look at the standardized extensions. MCP Apps and Tasks now ship under a versioned extensions framework. That framework is a formal path for adding capabilities of this kind, and it does so without changing the core protocol.

**If the goal is to connect to an enterprise identity system,** look at the hardened authorization. MCP authorization now aligns with production OAuth 2.0 and OIDC deployments. According to the changelog, servers therefore connect to systems such as Entra or Okta without workarounds.

One server may involve all three. Consider a team that wants to run its MCP server at the edge, offer an interactive UI, and connect to Okta. The request/response model is what permits the edge deployment, the versioned extensions framework is the route for the UI, and the alignment with OAuth 2.0 and OIDC covers the Okta connection.